**Q: I'm new to the Claude marketplace. Is there anything that lets Claude get at my Microsoft stuff, like my email and shared files?**

Yes. The Claude marketplace has a plugin called Microsoft 365, listed at claude.com/marketplace/plugins/microsoft-365. It lets you access four Microsoft services directly in Claude: SharePoint, OneDrive, Outlook, and Teams. The headline of the listing reads "Access SharePoint, OneDrive, Outlook, and Teams directly in Claude", and the page has an "Add to Claude" link. For your case, email is covered because Outlook is one of the four services, and the listing also says that you can search and analyze documents across sites and libraries.